**Getting a standalone chat's $50 into its cost code**

Fifty dollars of cost from a chat tagged `cost_code` = `CC-4410` sits outside every claude.ai project, next to a $200 USD project with the same tag. Asking the Usage and Cost Analytics API for project tags alone lists that $50 USD with no value and holds `CC-4410` at $200 USD. The total reaches $250 USD when the request is for a report with chat and session tags, a beta available to eligible Claude Enterprise organizations.